Three pending approvals in a Claude Managed Agents session need not cost three round trips. Build one `user.tool_confirmation` event per waiting tool call, with `tool_use_id` holding the `sevt_...` event ID behind that call, and submit them all in a single `events` request. Allows and denies may be mixed. A confirmation aimed at an event whose `evaluated_permission` is not `"ask"` gets a 400.

```json
{ "type": "user.tool_confirmation", "tool_use_id": "sevt_aaa111", "result": "allow" }
{ "type": "user.tool_confirmation", "tool_use_id": "sevt_bbb222", "result": "allow" }
{ "type": "user.tool_confirmation", "tool_use_id": "sevt_ccc333", "result": "deny" }
```